**The Synopsis in the clinical-trial-protocol skill uses the same wording whether it's a drug or a device, right?**

It does not. Anthropic's clinical-trial-protocol skill, in the anthropics/healthcare repository, treats the two differently in the Synopsis table. The Phase row reads "Phase 2" or "Phase 3" for drugs, and "N/A" or "Pivotal Study" for devices.

The Description of Study Intervention(s) row differs too. For a drug, Claude gives the name, dose, route and frequency, as in the skill's example "Pembrolizumab 200 mg IV Q3W". For a device, it gives the name, classification and a brief description of intended use. In either case, the row also includes a description of the comparator or control.